**Q: I'm starting a Zoom Team Chat integration and the auth options confuse me. How many approaches are there, really?**

Two are common, according to the team-chat skill in the partner-built Zoom plugin, which lives in Anthropic's knowledge-work-plugins repository on GitHub. The first is User OAuth with the authorization code grant. It goes with the user-level Team Chat API, where messages and actions appear as coming from a user. The second is client credentials, which goes with the bot-level Chatbot API, where messages and actions appear as coming from a bot. The choice of auth model therefore follows from whose name should be on the message: a person's, through the Team Chat API, or a bot's, through the Chatbot API.